**Follow-up questions that survive a restart**

Viktor's expense assistant for a theater company handles "What about $90?" correctly until the process restarts, and then the conversation is gone. The Claude Agent SDK for Python has two session modes. For in-memory multi-turn conversations, keep one `ClaudeSDKClient` context open and call `.query()` again. No history is re-sent, but the conversation dies with the process. Viktor needs the disk-backed mode: store the `session_id` from the final `ResultMessage` and pass `resume=session_id` on the next run.

```python
from dataclasses import replace

async with ClaudeSDKClient(options=expense_options) as client:
    await client.query("Lunch with Acme, $47")
    turn1 = [m async for m in client.receive_response()]
session_id = turn1[-1].session_id

resume_opts = replace(expense_options, resume=session_id)
async with ClaudeSDKClient(options=resume_opts) as client:
    await client.query("What about $90?")
    turn2 = [m async for m in client.receive_response()]
```

Here `expense_options` is his `ClaudeAgentOptions`. The transcript lives on the local filesystem, not on Anthropic's servers, so it is durable across restarts but not across machines.